To keep output predictable, the developer of an elevator-maintenance scheduler on Claude Opus 4.5 plans to set the reasoning allowance and the output limit to the same number, 8,000, assuming that both act as ceilings.

The two values do different jobs in extended thinking, the legacy mode where each Messages API request carries a thinking budget. `budget_tokens` is a target, not a cap, and Claude Opus 4.5 can stop well short of it. Only `max_tokens` is a hard limit. Equal values also break a rule: the budget must be at least 1,024 tokens and less than `max_tokens`, so that the answer has room. A valid pair in Python looks like this:

```python
max_tokens=12000,
thinking={"type": "enabled", "budget_tokens": 8000},
```

Extended thinking is deprecated, and Claude 4.7 and later models reject it with a 400 error.